**Supplying a Claude API key to Python code through the environment**

A Python program can call the Claude API without its key written in the code. The developer sets the key in an environment variable named `ANTHROPIC_API_KEY`, and the Anthropic Python SDK picks it up when the client is built. The call that does this is the argument-free constructor `anthropic.Anthropic()`, available once the package is imported:

```python
import anthropic

# Reads ANTHROPIC_API_KEY from the environment.
client = anthropic.Anthropic()
```